**When recreating the thread doesn't stick**

Recreating a Claude message thread (beta) normally fixes a 404: the full conversation goes up once and continue requests work again. Occasionally the first continue request afterward fails with `thread_not_found` too, a sign that the API might not be able to store this conversation. What the SDK thread helper does next depends on how it was created. By default it uploads everything again on each turn. It stops using `thread` only if `unsupported_request_behavior` was set to `continue_unthreaded`.